As a release manager, Chloe often asked Claude Code to comment on or close pull requests that teammates had opened. She tracked which unattended job had touched which pull request in a spreadsheet, because only some jobs showed the connection.

Agent view (`claude agents`, in research preview) links background sessions to pull requests, and Claude Code v2.1.205 widened the rules. Before, a session was linked only to a pull request that it created or checked out. In v2.1.205, sessions that edited, commented on, closed, or marked a pull request ready with the `gh` command-line tool were linked to it as well. Two more cases were added: a push began linking a pull request even when the local branch name didn't match, and a pull request whose creating command's output exceeded the inline limit was linked too. Chloe's comment-and-close jobs qualified as long as they used `gh`.